**Will I have to parse paragraphs from each subagent? And does Anthropic execute the shell commands?**

*Two worries before I port the orchestration mode example into my Claude API agent.*

Neither is the case. For results, the example hands subagents a `report_findings` tool, so what comes back is structured JSON instead of prose. That tool is separate from the Workflow tool, which the model uses to fan a task out to parallel subagents.

For shell access, the example uses `bash_20250124`. Anthropic defines that tool, but the example runs it locally, so the commands execute in the environment where your script runs. The Python version sets `BASH_TIMEOUT_SECONDS = 60` for those commands and `TOOL_RESULT_MAX_CHARS = 8000` for tool results.